**All of Anthropic's SDK clients take a user profile ID, so I assume it makes no difference which one I point at Amazon Bedrock. True?**

Not true. The clients differ in where they write the ID, which is the value that attributes a Claude request to an end customer. The SDK client built for the Claude API places it in the `anthropic-user-profile-id` header. Amazon Bedrock never reads that header, so the request ends up unattributed, and you shouldn't expect an error to warn you.

For Claude in Amazon Bedrock (`bedrock-mantle`), use the latest SDK client for `bedrock-mantle`, which is `AnthropicBedrockMantle` in Python. It writes the ID to the top-level `user_profile_id` field of the request body, where Bedrock looks for it.